A consultancy builds spending dashboards for two clients: a bakery franchise with a Claude Console organization and an engineering firm on Claude Enterprise. The developer expected to write two data loaders, because she took everything under `.analytics` in the Python SDK to be for Enterprise customers only.

Two distinct APIs share that accessor. The Claude Enterprise Analytics API is for Claude Enterprise organizations. The Usage and Cost Analytics API is separate, and it serves Console and Claude Enterprise organizations alike. It is reached through two beta accessors:

```
client.beta.organization.analytics.usage
client.beta.organization.analytics.cost
```

Her dashboards need usage and cost figures, so the Usage and Cost Analytics API is the one to build on for both the bakery franchise and the engineering firm. The shared `.analytics` prefix is a matter of naming and does not make the two APIs one.